# Where did it go? Locating content that seems absent from a Compliance API chat export

Use this lookup when something expected is missing from the Compliance API's claude.ai chat, file and project endpoints. They serve Claude Enterprise organizations only, for eDiscovery (electronic discovery) exports, data loss prevention enforcement and account-deletion responses.

**A Claude Code or Cowork session is not among the chats.** Transcripts of sessions in apps such as these belong to session transcript retrieval, not to the chat endpoints.

**There is no second record for work that continued in the cloud.** In the unified Claude experience, a chat that continues in a session in the cloud is returned as one chat. Look inside each message's `content`. There, `tool_use` blocks give the tool's `name` and `input`, and `tool_result` blocks give the output, linked by `tool_use_id`. Connector text kept in a file can also appear in a `tool_result` block. Some documented exceptions exist that chat messages do not return.

**A chat is listed, but its name is blank and its messages are empty.** Check `deleted_at`. When it is populated, the user deleted the chat in claude.ai, which removed its message content, attached files, tool-generated files and artifacts. Certain documented content remains after a delete. The chat stays in the list, and its messages come back without content.

**A chat cannot be retrieved in any form.** It may have been hard-deleted, which happens through the Compliance API itself or after the organization's retention window expires. Chat, file and project content is kept for as long as the organization's retention policy allows, and hard-deleted chats are not retrievable.